Someone who wants a widget of their own on an iPhone, iPad, or Android Home Screen can ask Claude to build it. Two conditions apply: the person needs a Pro, Max, or Ultra plan, where widgets are offered in beta, and the Claude app has to be updated first. Anthropic describes the feature under the title "Make your own phone widgets with Claude."